**If I ask Claude Code for a plan, isn't it obvious that I don't want code yet?**

Don't rely on it being obvious. In the planning step of a Claude Code workflow, ask Claude to think through the problem and create a plan, and tell it specifically not to write any code yet. The explicit instruction keeps the focus on the approach and the steps needed, rather than jumping straight to implementation. A request could read:

```
> Think through this feature and create a plan. Don't write any code yet.
```

This step comes after you have asked Claude to read the relevant files. When the plan looks solid to you, ask Claude to implement it.